**Stop reason says `tool_use`. Show me the Go code that finds the call and turns its arguments into typed values.**

With the Claude Go SDK, type-switch on each content block and match `anthropic.ToolUseBlock`, the variant for a tool call. Then unmarshal its raw input into a struct whose `json` tags match your schema's property names. For an `add` tool with integer inputs `a` and `b`:

```go
for _, block := range resp.Content {
    switch variant := block.AsAny().(type) {
    case anthropic.ToolUseBlock:
        var in struct {
            A int `json:"a"`
            B int `json:"b"`
        }
        if err := json.Unmarshal([]byte(variant.JSON.Input.Raw()), &in); err != nil {
            log.Fatal(err)
        }
        fmt.Println(in.A + in.B)
    }
}
```

`Raw()` returns a JSON string, which explains the `[]byte` conversion. Run this only after confirming the `tool_use` stop reason, because other stops can cut a call off.